Connectors link Claude Cowork to the systems that it works with directly. In the cloud cost anomaly workflow, which finds and explains jumps in a cloud bill, you add one connector for each tool you want Claude to use. The workflow names three tools: Snowflake, Datadog and GitHub, with GitHub marked optional. You control the permissions and access that Claude has.